For a throwaway experiment on his laptop, Tomás wants to hit the MCP Inspector's backend routes without sending any credential. He set `DANGEROUSLY_OMIT_AUTH=yes`, and his requests were still checked.

The MCP Inspector web backend protects its `/api/*` routes with a token check. `DANGEROUSLY_OMIT_AUTH` disables that check entirely, but only the values `true` and `1` turn it off. `yes` does nothing.

```bash
DANGEROUSLY_OMIT_AUTH=true mcp-inspector --web
```

Tomás must never combine this variable with `DANGEROUSLY_BIND_ALL_INTERFACES`, the opt-in that lets the backend bind a wildcard host such as `0.0.0.0`. The web backend spawns processes and holds OAuth tokens, so anyone who can reach it can drive it. If his real goal is a credential that doesn't change between launches, `MCP_INSPECTOR_API_TOKEN` pins the token and leaves the check on.